# Case study: where a `fullscreen`-only MCP App view ends up in Claude

A diagram editor built with the MCP Apps SDK declares one display mode in its TypeScript:

```ts
const app = new App(
  { name: "diagram-editor", version: "1.0.0" },
  { availableDisplayModes: ["fullscreen"] }
);
await app.connect();
```

With `fullscreen` listed and `inline` absent, Claude on the web and Claude Desktop put a card in the conversation in place of the view, which is the rendered instance of the editor's UI. Every new tool call opens a new view, and its position depends on what is already on screen.

**A file is open in the side panel.** The new editor view waits behind its card in the conversation. The same holds when the panel shows another connector's view.

**An earlier editor view is in the side panel.** The two views share a connector, so the new one replaces the old one. A shared connector is the condition for replacing a view in the panel.

**Another connector's view is full screen.** The editor view can replace it, since origin doesn't matter for a full-screen view. Timing does matter. Claude must get `ui/notifications/initialized`, which `app.connect()` sends, no later than 15 seconds after it starts to load the new view. The time spent reading the `ui://` resource and loading the view is part of those 15 seconds. A view that starts after the deadline appears in the conversation, behind the full-screen view.

**The organization has no side panel.** The editor view appears in the conversation even though it didn't list `inline`, so its layout has to work there too.